Linear, GitHub and Slack are each connected through an MCP server entry in the full-featured template of Anthropic's create-cowork-plugin skill. GitHub's entry is type `http` at https://api.githubcopilot.com/mcp/, and Slack's is type `http` at https://slack.mcp.claude.com/mcp. Linear is the only one with type `sse`:

```json
"linear": {
  "type": "sse",
  "url": "https://mcp.linear.app/sse"
}
```

The keys `linear`, `github` and `slack` all sit inside the `mcpServers` object, each holding a `type` and a `url`. That object is the content of `.mcp.json` in the `engineering-workflow` example plugin.